**Q: I figured the legal-builder-hub installer checks my trusted sources in the CLAUDE.md profile. Correct?**

No, the installer's gate reads a different file. Before fetching anything, `/legal-builder-hub:skill-installer` reads:

```
~/.claude/plugins/config/claude-for-legal/legal-builder-hub/allowlist.yaml
```

It does not take the allowlist from the CLAUDE.md profile. For that reason the `cold-start-interview` skill of the `legal-builder-hub` plugin (anthropics/claude-for-legal) writes the allowlist to `allowlist.yaml` itself. If the answer were recorded only in the profile, the installer would see an empty allowlist and fall back to permissive mode regardless of what you said. The skill describes that outcome as "silently defeating the headline structural defense." The profile still carries a summary of the policy for humans to read.